**Quick way to see the issuer inside a JWT from the shell? Anthropic's Workload Identity Federation rejects mine.**

With the token in `$JWT`, this prints its `iss` claim:

```bash
jq -rR 'split(".")[1] | gsub("-";"+") | gsub("_";"/") | @base64d | fromjson | .iss' <<< "$JWT"
```

Compare the output byte for byte with the `issuer_url` that you registered for the issuer. The two must be exactly equal, so look closely at the scheme and at whether one of them ends in a slash. `https://idp.example.com` and `https://idp.example.com/` count as different values. Any difference makes the token exchange fail with `401 authentication_error`, whose message, `Authentication failed`, won't mention the issuer.